The federation rule, with an ID of the form `fdrl_...`, is the binding piece of Workload Identity Federation for the Claude API. It joins a federation issuer (a registered OIDC identity provider) to a service account (a non-human identity in the Anthropic organization). Its meaning reads: "when a JWT from issuer X has claims that look like Y, mint a token for service account Z with scope S." An issuer is not limited to one rule. It can have many, such as one per team, namespace, or permission level.